**Q: After reconnecting, how do I tell which calls in the history are already settled? Does a confirmation count as settled?**

Only for some kinds of call. In Claude Managed Agents with async tools (beta, header `managed-agents-2026-04-01`), first collect the custom tool calls and the calls whose `evaluated_permission` is `ask` (`evaluatedPermission` in Java and PHP, `EvaluatedPermission` in C# and Go). Keep one entry per call, because the primary thread also lists its subagents' calls.

Then remove any call that has a result on the thread that made it. Also remove a built-in or MCP call that has a confirmation on that thread. The confirmation rule covers only built-in and MCP calls, so a custom tool call that you allowed still needs its result.